A freelance bookkeeper with an individual Claude subscription keeps wishing for a small tile on her phone's main screen, made for her own day, so that she can glance at it without opening an app. She wonders whether Claude can make one for her.

It can, as a beta feature. On December 14, 2026, the Claude changelog announced that people using the Claude app for iPhone, iPad, and Android could ask Claude for a personal Home Screen widget. A widget is a small panel placed on the phone's Home Screen; the announcement pictured a blue meeting widget reading "Budget review in 24:56" with a Join button. The beta covers Pro, Max, and Ultra plans, so the bookkeeper needs one of those three. She then updates the app and asks Claude in a chat to make the widget.